**Q: I thought commenting "@claude review" signs the PR up for a review on every later push. Is that right?**

It doesn't. In Code Review for Claude Code (Team and Enterprise plans, not available with zero data retention), three PR comments do different things:

- `@claude review` starts a single review without opting the PR into push-triggered reviews. It works whatever trigger the repository is configured with.
- `@claude review always` starts a review and opts that PR into push-triggered reviews from then on.
- `@claude review stop` turns those push-triggered reviews off.

For a review on each subsequent push to that pull request, use the `always` form.